From a shell, a platform that Anthropic has approved can fetch the versions of an eligibility list with one command against `api.anthropic.com`. The documented command includes an API key in the `Authorization` header, the `anthropic-version` and `anthropic-beta` headers, and a policy attestation key in the URL's query string. curl moves the `-d` data into the query string with `-G`, producing a request to the Claude API's beta List Eligibility Lists endpoint.

```bash
curl -G https://api.anthropic.com/v1/user_profiles/eligibility_lists -H 'anthropic-version: 2026-10-21' -H 'anthropic-beta: platform-efs-attestation-2026-11-05' -H "Authorization: Bearer $ANTHROPIC_API_KEY" -d 'policy=policy'
```